**Timeline: one chat and its attachment, seen through the Compliance API**

Following a single Claude Enterprise chat over time shows what the Claude Compliance API can return at each stage.

**Upload.** A user attaches a PowerPoint deck to a chat in claude.ai. For some Word, PowerPoint, and PDF uploads, claude.ai stores the attachment as extracted text, and this deck is one of them.

**Export.** A nightly job retrieves the chat and calls the file content endpoint. The endpoint returns the extracted text, and the original deck is not available through the API. The job saves each record along with provenance metadata for chain of custody: which endpoint served it, the query parameters that were sent, the timestamp of the run, and a content hash of the record. For the attachment, the content that was exported is the text and not the uploaded slide file.

From here the chat can end in three ways.

**The user deletes it in claude.ai.** The chat continues to appear in listings with `deleted_at` populated. Its content is no longer retrievable.

**The retention policy removes it.** Chat, file, and project content is kept according to the organization's claude.ai retention policy. Once that policy has removed content, the Compliance API cannot return it.

**A caller hard-deletes it.** A `DELETE` request through the Compliance API is permanent, with no recovery window, and the content is excluded from then on.

In all three endings the API no longer supplies the content. The copy taken at the export stage, identified by its endpoint, parameters, run time, and hash, is the one the organization still holds.